What end customers can actually do with a product determines whether Claude Platform counts it as promptable or non-promptable. The product's category is only a guide. A support assistant confined to help content, declining all other requests, is non-promptable, yet it becomes promptable once customers can have it write an essay. Because a decision that small can move a product from one class to the other, the platform's example offerings are presented as typical versions only. A developer whose product behaves differently from the matching example classifies it by its own end customers' abilities.